"How much rework will it take to compare a second prompt next month?" asks the owner of a Claude app that drafts real-estate listings. Very little, provided the eval runner (the script that feeds test cases to the app and grades the outputs) started from `runner-scaffold.mjs` in the Claude API skill.

The scaffold exposes four command-line flags: `--variant`, `--model`, `--reps` and `--timeout-s`. It is already shaped for the hillclimb loop, `/claude-api hillclimb`, which adds changed versions of the app as new variants. The second prompt therefore arrives through one flag, `--variant v2`, with no refactor of the script.

Variant directories must be named exactly `baseline` or `v<N>`. The skill's report builder silently ignores a name such as `v1-better-prompt`, so a descriptive title belongs on the first line of the variant's `change.md`.